**Q: How does the employment-legal log-leave skill decide which deadline comes first?**

The log-leave skill, in the Employment Counsel plugin of Anthropic's claude-for-legal repository, has Claude compute the first upcoming deadline from the status of the designation notice and the medical certification. It gives three rules:

- If the designation notice has not been sent, the deadline is 5 business days from the leave start.
- If medical certification was requested but not received, the deadline is 15 days from the request date.
- If both were sent and received, the next deadline is at 75% exhaustion.

The first rule counts business days, while the second says simply 15 days. These are the skill's rules for computing a date, and the plugin treats every output as a draft for attorney review, not a legal conclusion.